**I'm building my first web app with Claude. Should the API request come from my page's JavaScript or from a server?**

Send it from a server that you run. The Claude API should be called from your own back end and not from code that executes in a browser. The reason is credential theft: any person able to open your webpage can copy a credential, such as an API key, out of the page's code. With that copy, they can do anything that the credential allows.

This holds for internal tools as well as public sites. In practice, your page talks to your back end, and the back end calls Claude, for example with the Anthropic TypeScript SDK (`@anthropic-ai/sdk`) on Node.js 20 LTS or a later non-EOL version.